For data handling, mid-conversation system messages (`role: "system"` messages sent to `/v1/messages`) are eligible for zero data retention and for HIPAA readiness. The zero data retention eligibility has a caveat: restrictions apply to Covered Models. These messages flow through the standard inference path, and nothing is stored server-side after the response. Model support is narrower than the full Claude lineup, since only select models accept them; on other models, use the top-level `system` field or migrate to a supported model.